Which status code should follow the allow button? A developer at a moving company's quote service is writing the last handler for its Claude connector, and an older part of the codebase answers with 307 everywhere.

Signing in with Claude (beta; endpoints and behavior can change) rules that code out here. After a person submits the permission form, where they let Claude access their account, every redirect uses status 302 or 303. A 307 sends the form's contents to the client.

The final redirect completes Claude's request, the authorization request that Claude sent to the quote service's server. It goes to that request's `redirect_uri` and carries the server's own authorization code together with Claude's `state`. The server sends it only if it saved Claude's request less than 30 minutes earlier.